The MCPJam connector, listed in the Claude marketplace, gives Claude five kinds of work to do on a user's MCPJam projects. Claude can browse saved MCP (Model Context Protocol) servers, inspect the tools of those servers, create and manage evaluation suites, launch evaluation runs, and investigate failures through results and traces. The connector needs an MCPJam account with project access, and evaluation runs consume the organization's MCPJam credits or configured provider keys.